How should a long-running Claude conversation keep its context under control? For the majority of use cases, the answer is server-side compaction, the primary strategy for this job. It generally wins out over compaction performed client-side by an SDK as well. The exception is a scenario where it matters exactly what is removed, such as clearing old tool results or earlier thinking blocks specifically. That finer control comes from the context editing strategies, a beta Claude API feature.